At a software company, the general counsel has three requests on his desk about one closed investigation. The head of people must decide whether to discipline an engineer, the directors want to know what happened, and a law firm is about to take over the dispute.

The internal-investigation skill in the employment-legal plugin of Anthropic's claude-for-legal repository defines one summary type for each of these readers:

- **HR summary**, for an HR decision on disciplinary action.
- **Leadership/Board summary**, for a governance decision.
- **Outside counsel briefing**, for handing the matter off for litigation or deeper review.

Each type is tied to the decision it supports and has its own contents. For instance, the HR version has no legal analysis, while the outside counsel version includes legal exposure analysis. He would run `/employment-legal:investigation-summary` and name the audience when Claude asks.